Why would a self-hosted Claude Managed Agents server answer `400` and ask for a `github.com` URL when its operator configured only `git.example.com`? The error names `github.com` regardless of which Git hosts are allowed. What it signals is that the host in the submitted repository URL doesn't appear in the server's list of permitted Git hosts. That list is the setting `git.allowed_hostnames`, and comparing the URL's host with its entries shows the mismatch.